**The service map in Anthropic's "Ship Your First Managed Agent" workshop**

Anthropic's GitHub repository anthropics/cwc-workshops contains a workshop called "Ship Your First Managed Agent", in which participants build an on-call agent team on Claude Managed Agents. The workshop is a sample that is not maintained and does not accept contributions. Its setting is a fictional e-commerce stack, and one of the files describing that stack is `memory-seed/service-map.md`. The file is sample data, and it has two parts.

The first part is a table giving each service's owning team, its database and its other dependencies:

| Service | Team | Database | Other dependencies |
|---|---|---|---|
| checkout | payments | db-primary | stripe-api |
| cart | storefront | db-primary | none |
| inventory | supply | db-inventory | redis cache in front of SKU lookups |
| auth | identity | none | idp.internal |

Short notes follow the table and spell out which services share a database. Checkout and cart both run on db-primary. Inventory has a database of its own, and nothing else reads db-inventory.

Those notes carry a lesson about on-call triage, the work of deciding where a problem lies after a page, meaning an alert sent to the engineer on call. Of checkout and cart the map says, "When one of them hammers it, the other one suffers." An alert can therefore name the victim and not the cause. According to the map, when cart is paged and cart has had no deploy, the problem very often belongs to checkout, and the same holds in reverse. Its instruction is to "Check `db-primary` metrics before blaming the paged service."